Linking a cloud account is followed by another step: Anthropic shares your existing user profiles with it. While that runs, the Verification Portal for Claude Platform labels the account **In progress**, and waiting is the only action needed. The sharing can also stall without affecting the link itself. Reach out to your account team or Anthropic support when a stall persists, which you'll recognize by the status **Taking longer than expected** not going away.